**Do I need to write code to count as an MCP contributor?**

*I fixed a few docs typos and answered some questions from newcomers, but I've never touched the protocol code. Am I even a "contributor"?*

Yes. SEP-2148, the Model Context Protocol (MCP) Contributor Ladder, is a Process proposal with Final status, created on 2026-01-15, and it gives the title Contributor to anyone who has contributed to MCP in any form. The role has no formal requirements. Opening an issue or a discussion counts, as does submitting a pull request, taking part in working group discussions, improving documentation, or helping other community members. Your typo fixes and your answers to newcomers each qualify on their own.